# How to work on WSL files with Claude Desktop on 3P

This guide is for Windows users of Claude Desktop on third-party (3P) whose files live inside Windows Subsystem for Linux (WSL). The aim is to make those files available as a workspace folder, a folder attached to a session so that the agent can read, create and modify its contents.

**1. Run the Windows app.** Claude Desktop has no installation path inside WSL, and it does not need WSL in order to run. The sandbox that it uses for tasks relies on the virtualization built into the operating system, and the readiness check verifies that virtualization.

**2. Find the distribution's UNC path.** It takes one of these forms, where `<distro>` is the distribution's name:

```
\\wsl$\<distro>
\\wsl.localhost\<distro>
```

**3. Map that path to a drive letter.** Raw UNC paths are not supported as workspace folders. The same holds for an ordinary share such as `\\server\share`, which also has to become a mapped drive such as `Z:\` before anyone can attach it.

**4. Attach the mapped drive yourself.** Choose it in the folder picker. The agent cannot attach a network-drive path on its own. The only other route also goes through you: clicking **Allow** if Claude Desktop asks whether the agent may access that folder. Restricting this step to the user is a security boundary.

**Alternative to steps 2 through 4.** Copy the files out of WSL into a local Windows folder and attach that folder instead.